**Q: I'm in-house M&A counsel. Am I right that the corporate-legal plugin's materiality thresholds aren't only about contract value? And what else is adjustable for deals?**

You're right. In the M&A module settings that `/corporate-legal:customize` can adjust, materiality thresholds cover contract value, headcount and revenue. The skill, which is part of the corporate-legal plugin in Anthropic's anthropics/claude-for-legal repository, lists three more settings in the same module. One is the data room platforms you trust. Another is the trust level for AI bulk review, for which it names Luminance / Kira. The last is the deal-team briefing cadence. Each can be changed individually without re-running the plugin's cold-start interview.